Halfway through a design sketch for a warehouse-robot log analyzer, a Go developer has listed four routines to write by hand: fetch the agent's skills, execute its tool calls, send back the results, and finish. The notification receiver already works.

Those routines exist in the SDK. In Claude Managed Agents (beta), a webhook-triggered self-hosted worker starts when `session.status_run_started` fires, drains the work queue, and passes each claimed work item to one method. Go names it `HandleItem()`, TypeScript names it `handleItem()`, and Python names it `handle_item()`. The method downloads skills, runs tool calls, posts results back, and returns, so the developer's handler supplies the draining loop around it.

One exception applies: on Claude Models on Google Cloud (Anthropic managed), you implement your own worker instead of using the CLI or SDK worker.